# Decision guide: choosing a minimum Claude Code version from the June 2026 releases

Claude Code 2.1.163 (June 4, 2026) added the managed settings `requiredMinimumVersion` and `requiredMaximumVersion`. With them, Claude Code refused to start on a version outside the allowed range and pointed the user to an approved one. An administrator picking a lower bound can work backward from the behavior that the team depends on.

**The team wants a confirmation before risky writes.** That behavior arrived in 2.1.160 (June 2, 2026). The release added a prompt before writing to `.zshenv`, `.zlogin`, `.bash_login` and `~/.config/git/`, because those writes could lead to unintended command execution. It also made `acceptEdits` mode prompt for build-tool config files that grant code execution, among them `.npmrc`, `.yarnrc*`, `bunfig.toml`, `.bazelrc`, `.pre-commit-config.yaml` and `.devcontainer/`.

**Scripts in background sessions have cleanup handlers.** Version 2.1.160 covered this as well. Teardown by `claude rm`, `claude stop` or idle reap began sending SIGTERM to running shell subprocesses ahead of SIGKILL, so that the handlers ran.

**Team instructions use the `ultracode` keyword.** Version 2.1.160 renamed the dynamic-workflow trigger from `workflow` to `ultracode` and highlighted it in violet in the prompt input. The word "workflow" stopped triggering a run, though a request for one in the user's own words continued to work.

**Parallel tool calls must survive one failure.** This needs 2.1.161 (June 2, 2026), in which a failed Bash command stopped canceling the rest of its batch and every tool returned its result independently.